**If Claude passes a garbage date format to my datetime tool, `strftime` will throw an exception for me, won't it?**

Not for input like the one tested in the Claude with Amazon Bedrock course. The Python tool function there hands its `date_format` argument straight to `strftime`:

```python
from datetime import datetime, timedelta

def get_current_datetime(date_format="%Y-%m-%d %H:%M:%S"):
    return datetime.now().strftime(date_format)

get_current_datetime("lkajsflkajsfd")
```

That call raises no error. Its output is "lkajsflkajsfd", the same nonsense string that went in, with no date or time in it.

If you want a bad format rejected, add the check yourself. The recommended practice for Claude tool functions is to validate inputs and raise an error when validation fails, with a meaningful message, because Claude will try to call the function a second time after an error.